If you plan to pause while linking a cloud account and return later, come back in the same browser, because Anthropic's Verification Portal keeps an attempt nowhere else. Timing counts too. Saving starts once the cloud-side setup is finished and you confirm it in the portal, which you do by clicking **I've granted access**.